**Q:** Do the PR Review Toolkit agents only run when I ask, or can one start without me requesting it?

**A:** They can also be used without a request. The README of Anthropic's PR Review Toolkit plugin says that Claude may proactively use the plugin's agents based on context, and it pairs four situations with agents:

- After code is written, Claude may use `code-reviewer`.
- After docs are added, it may use `comment-analyzer`.
- After types are added, it may use `type-design-analyzer`.
- Before a pull request is created, it may use multiple agents as appropriate.

The README's word is "may", so it describes this as a possibility. You can still trigger an agent yourself by asking a question that matches its focus area.